A startup founder noticed that his developers announce finished work in different words. To catch them all, he wrote three almost identical bullets in his Claude Code agent file, one per expression.

Anthropic's plugin-dev plugin advises against that. The agent-development skill's guide "Agent Triggering: Best Practices" says that when one intent is commonly phrased several ways, the author should not write near-duplicate scenarios that differ only in the literal phrase. They should be collapsed into one prose scenario that names the variation. The guide's example does this for the moment before a pull request:

> **Pre-PR sanity check.** The user signals (in any phrasing — "ready to open a PR", "I think we're done here", "let's ship this") that they're about to open a pull request.

His three bullets in the "When to invoke" section become one, with the alternative phrasings mentioned inside it.